# Design note: a code review assistant on Claude Sonnet 4.6

**Goal.** The assistant should review our code, remember what past reviews taught it, and cope with long reviews. The design uses two Claude features, the memory tool and context editing, with the model `claude-sonnet-4-6`.

**Learning between reviews.** Claude's memory tool (`memory_20250818`) carries knowledge from one conversation to another. It lets the assistant learn debugging patterns from earlier reviews, spot similar bugs in future sessions, and accumulate code quality knowledge that is particular to our team.

**Where memories live.** The memory tool is file-based: memories are kept under the `/memories` directory. Its implementation is client-side, meaning that it runs in our application, and this gives us as developers full control over it.

**Handling long reviews.** Memory is the answer to forgetting between sessions, and a context window that fills during one review is a separate problem. Context editing, which manages context automatically, covers it. The strategy chosen here is tool use clearing, `clear_tool_uses_20250919`, which clears old tool results once the context grows large.

**Division of work.**

| Concern | Feature |
|---|---|
| Learning bug patterns across reviews | Memory tool, `memory_20250818` |
| Keeping one long review manageable | Context editing, `clear_tool_uses_20250919` |

**Delivery.** An assistant of this kind can be integrated with claude-code-action to review GitHub pull requests, which is the planned route to production.